A mobile developer, Tomás, works in long Claude Code sessions over a large codebase. His dashboard shows a surprisingly small input figure, and he suspects that data is being lost on the way to his backend.

The likely explanation is the `type` attribute on Claude Code's OpenTelemetry metric `claude_code.token.usage`. It takes four values: `"input"`, `"output"`, `"cacheRead"` and `"cacheCreation"`. The `"input"` type leaves out tokens that were read from or written to the prompt cache. Cache reads are counted under `"cacheRead"`, and cache writes under `"cacheCreation"`. A panel filtered on `"input"` alone therefore omits all cached tokens, and Tomás needs to chart the two cache types next to it.

One limit affects his breakdown: `"cacheCreation"` counts writes with the five-minute cache lifetime and writes with the one-hour lifetime together, so `type` cannot separate them.